**Which Anthropic host has to be open for self-hosted Claude Code runners, and what goes over it?**

Allow `api.anthropic.com` on port 443 over HTTPS. It's required for a Claude Code self-hosted environment (public beta, Team and Enterprise plans) that isn't behind a self-hosted Agent Proxy. This one host carries:

- the runner control plane and session streaming
- model inference
- feature flags
- product analytics
- JWKS key fetches
- commit signing
- Anthropic-managed git, when the runner has `--use-anthropic-git-proxy` set

Anthropic-managed git uses WSS, the secure WebSocket protocol, so permit that on the same host and port if you set the flag. Behind a self-hosted Agent Proxy, the runner egress rule replaces the usual list of allowed hosts.